A data engineer at a managed care plan is asked to get the company's billing records into a screening tool and needs to know what shape they must take. The fraud-detection skill in Anthropic's Claude for Healthcare plugin expects her 837 (electronic claim) or encounter feed to be mapped into six tables: `claims`, `claim_lines`, `claim_dx`, `members`, `enrollment` and `inpatient_stays`.

The file `claims-schema.sql` defines those tables, and LOAD-CLAIMS.md gives the loading instructions. The finished tables belong here:

```
~/.claude/data/healthcare/fraud-detection/data-cache/corpus.duckdb
```

That database is the input to the skill's pipeline, whose first stage runs 22 deterministic detectors over it. Public reference data is handled separately by the `fetch-reference.js` script. The plugin is experimental and provided as-is for evaluation against test or sandbox systems.